Every time her group reaches a choice, Hannah hesitates and asks a Core Maintainer whether the group may decide it alone. She leads a Model Context Protocol (MCP) Working Group, a group that produces concrete deliverables, and the constant checking slows everything.

SEP-2149, a Final process proposal created 2025-01-15, requires each Working Group to define its decision authority explicitly in a charter section called "Authority & Decision Rights." There Hannah documents which decisions the group can make and at which authority level. The decision-making process and escalation path themselves come from the governance rules (Sections 1.4 and 1.5), so she does not rewrite them.

Her colleague who facilitates an Interest Group can skip this section: Interest Groups do not make binding decisions and do not need it. SEP-2149 is preserved as a historical record, and later changes are not reflected in it.